`actor.email_address` on a Compliance API Activity Feed activity holds the address the person had when the activity was recorded, which makes it the wrong key for an allowlist. A list of people who manage Security posture attestations belongs in your security information and event management (SIEM) system and should contain their `user_id` values. The sample rule compares against that list like this:

```sql
actor.type == "user_actor" AND actor.user_id IN allowed_user_ids
```